The nightly job at a museum audio-guide company writes exhibit descriptions with Claude through the Claude API Java SDK's `FoundryBackend`, and its startup banner prints where requests are headed. After the move to the SDK's major version after v2, the one that uses API version `2026-10-21`, the banner line stops compiling.

The getter it called, `getBaseUrl()`, is removed from `FoundryBackend`. Its replacement is `baseUrl()`, which returns the URL that requests go to. That URL is the base URL you set, or the one built from the Foundry resource, and it ends in `/anthropic`.

```java
// Before (v2)
System.out.println("Sending to " + backend.getBaseUrl());

// After
System.out.println("Sending to " + backend.baseUrl());
```

Any code that parses the printed address or compares it with an expected string should allow for the `/anthropic` ending.